Aiko consults for two companies and has a Claude account for each. She launched a deep review under the first, signed in to the second to answer a question, and now Claude says the review's session wasn't found.

The work isn't necessarily gone. An ultrareview, the cloud review that Claude Code starts with `/code-review ultra` (a research preview), may still finish under the account that started it. As long as the review is still running, Aiko can re-attach it in two steps. First she signs back in as the original account. Then she resumes the conversation in which she launched the review:

```bash
claude --resume
```

Re-attaching this way applies while the review is in progress, and reviews typically take 5 to 15 minutes, so she should switch back promptly.